**My Claude API bill is too high. Should I just switch to a cheaper model first?**

Not as the opening move. Cost levers on the Claude API fall into two groups, and the sequence matters. Begin with the free wins, which cut what you pay without lowering output quality: prompt caching, input-token hygiene, loop hygiene, output-token hygiene and batch processing. After those, look at the tradeoff levers: budgets, effort, model choice and multi-model architectures. A model switch belongs to that second group. Tradeoffs come last because each one alters what the model can do, and pushing one too far costs quality that the free wins leave intact. Judge results by cost per completed task too, since a cheaper model that fails still bills its tokens and then the retry.